**Q: Is there a shortcut in Anthropic's financial services repo for pulling up upcoming catalysts?**

Yes. The equity-research vertical plugin in Anthropic's GitHub repository anthropics/financial-services includes a slash command named `catalysts`. Its definition lives at `plugins/vertical-plugins/equity-research/commands/catalysts.md`, and the front matter states its purpose:

```
---
description: View or update the catalyst calendar
argument-hint: "[timeframe, e.g. 'next 2 weeks']"
---
```

The description names two uses: looking at the catalyst calendar and updating it. Vertical plugins in that repository bundle skills, slash commands and data connectors by financial-services vertical, and they can be installed on their own. The repository's README warns that nothing in it is investment, legal, tax or accounting advice.